**Document QA on images with Claude**

Document QA (question answering) goes past transcription: Claude is asked a specific question about information in an unstructured document and answers it. The Claude Cookbook recipe "How to transcribe documents with Claude" shows this with `claude-opus-5-5` and the Anthropic Python SDK. An image of a page was sent with the question "Which is the most critical issue for live rep support?" Claude drew on the hierarchy-of-importance pyramid pictured on the page and named Product Quality/Liability Issues as the most critical.